**Case study: a recipe company brings Claude to an iPhone app and two backends**

A small recipe company wanted Claude in three places: a Swift app already written against Apple's `LanguageModelSession` API, a .NET service that generates shopping lists, and a Java service that tags new recipes overnight.

The backends were the simpler choice. Anthropic publishes client SDKs, meaning general-purpose clients for the Claude Messages API, in eight languages: Python, TypeScript, C#, Go, Java, PHP, Ruby, and Rust, with Rust still in beta. Both backend languages were on that list.

- The .NET service took the `Anthropic` package from NuGet, latest version `13.25.0`. This C# SDK supports .NET Standard 2.0+ and offers `IChatClient` integration.
- The tagging service took `com.anthropic:anthropic-java`, latest version `3.27.0`. The Java SDK uses the builder pattern and does asynchronous work through `CompletableFuture`.

One engineer had budgeted time to write retry logic and tracing for each service. The team dropped that work, because every Anthropic client SDK ships with retries, streaming, error handling, and OpenTelemetry tracing built in. Each one is also type-safe and follows the idioms of its own language, so the C# and Java code could each look native.

The phone app called for a different kind of tool. Swift is not among the eight client SDK languages, but Anthropic provides the Apple Foundation Models library, a Swift package that makes Claude available through `LanguageModelSession`. The team recorded one caution in its plan. This package belongs to Anthropic's libraries and integrations, which expose Claude through another framework's API surface. It is not a general-purpose Messages API client, so any feature that needed such a client was assigned to the C# or Java service.